Stuck on how to improve her agent's instructions, a computer science student notices a folder of finished-looking versions and wonders whether she can simply run one.

The Eval-Driven Agent Development workshop, in the GitHub repository anthropics/cwc-workshops, keeps the two kinds of files apart. `resources/` holds the agent and environment definitions, and all changes to the agent are made there. `solutions/` holds evolved agent definitions, the workshop's worked answers.

The workshop's CLAUDE.md tells Claude not to reference `solutions/` unless explicitly asked, so the student has to request it outright. Even then, Claude is told not to deploy those agents directly. It should copy their system prompt changes into `resources/agent.yaml` and iterate on that agent. She therefore continues with the same agent, now carrying the system prompt changes from the solution.